# Worked example: a private Postgres store for Claude apps gateway

A platform team adapts Anthropic's Google Cloud example of Claude apps gateway, which runs on Cloud Run or GKE and forwards Claude Code model requests to Google Cloud's Agent Platform. They treat it as a working example for infrastructure they manage, since it is not a supported production deployment.

They begin with `gcloud services enable` for ten APIs, each written as `<name>.googleapis.com`: aiplatform, artifactregistry, sqladmin, secretmanager, iamcredentials, iam, compute, servicenetworking, run, and container.

Next comes the store, a Cloud SQL for PostgreSQL instance that holds session state. With `PROJECT_ID` and `REGION` exported, they create a VPC and set up Private Services Access, which is needed once per VPC:

```bash
VPC=cc-gateway-vpc
gcloud compute networks create "$VPC" --subnet-mode=custom
gcloud compute networks subnets create cc-gateway-subnet \
  --network="$VPC" --region="$REGION" --range=10.0.0.0/24

gcloud compute addresses create "google-managed-services-${VPC}" \
  --global --purpose=VPC_PEERING --prefix-length=16 --network="$VPC"
gcloud services vpc-peerings connect \
  --service=servicenetworking.googleapis.com \
  --ranges="google-managed-services-${VPC}" --network="$VPC"

gcloud sql instances create claude-gateway-db \
  --database-version=POSTGRES_16 --edition=enterprise --tier=db-g1-small --region="$REGION" \
  --network="projects/${PROJECT_ID}/global/networks/${VPC}" --no-assign-ip
gcloud sql databases create claude_gateway --instance=claude-gateway-db
PGPASS="$(openssl rand -hex 24)"
gcloud sql users create gateway --instance=claude-gateway-db --password="$PGPASS"

PRIVATE_IP="$(gcloud sql instances describe claude-gateway-db \
  --format='value(ipAddresses[0].ipAddress)')"
GATEWAY_POSTGRES_URL="postgres://gateway:${PGPASS}@${PRIVATE_IP}:5432/claude_gateway?sslmode=require"
```

The instance has no public IP, so the team must place the Cloud Run or GKE runtime on `cc-gateway-vpc` or route it there.

The Postgres URL goes into Secret Manager, where it joins `gateway.yaml`, the JWT signing key, and the OIDC client secret. The remaining parts are an Artifact Registry repository for the image, a service account, an HTTPS front end, and the Cloud Run service or GKE Deployment that runs the container.